**Q: I already have a profile id stored from last month. Do I need the beta client to look it up and attach it to a Claude request in C#?**

No. User profiles are non-beta in the Claude API C# SDK. Fetch a known profile with `client.UserProfiles.Retrieve(id)`, see the existing ones with `client.UserProfiles.List()`, and make new ones with `client.UserProfiles.Create(...)`. To attach a profile to a request, put the id that was returned for it in `UserProfileID` on the `MessageCreateParams` from `Anthropic.Models.Messages`:

```csharp
var message = await client.Messages.Create(new MessageCreateParams
{
    Model = "claude-opus-5-6",
    MaxTokens = 1024,
    UserProfileID = profileId,
    Messages = [ new UserMessageParam { Content = "Hello, Claude" } ],
});
```

Here `profileId` holds your stored id. Mind the capitalization: the property ends in `ID`.